A project coordinator takes notes while an architect presents floor plans from her screen. He would like a button that captures what is being shown at that moment and drops the picture onto the page. Their meeting app uses the Zoom Video SDK for Web.

`stream.screenshotShareView()` takes a screenshot of the active share. The awaited call returns a blob, which is a chunk of binary data rather than something the page displays directly. To show it, the code turns the blob into a URL with `URL.createObjectURL(blob)` and uses that URL as the `src` of an `img` element:

```javascript
const blob = await stream.screenshotShareView();

const url = URL.createObjectURL(blob);
const img = document.createElement('img');
img.src = url;
document.body.appendChild(img);
```

The last line appends the image to the document body, where the coordinator sees the captured plan.